**Reading "(subagent hit the turn limit before finishing)"**

The string "(subagent hit the turn limit before finishing)" appears in Anthropic's orchestration-mode example (Claude API, Python SDK) when a subagent, one worker loop in the parallel fan-out, uses all its allowed turns without ending. The intended ending is different: the worker submits a summary and findings through a tool call, the loop stops, and the submitted input comes back as JSON text. That tool is `report_findings`, and the turn allowance is the constant `MAX_SUBAGENT_TURNS`.

```python
case "report_findings":
    report = json.dumps(block.input, indent=2)
    output, is_error = "Findings recorded.", False
```